Amara, a backend engineer, asked Claude Code to open a pull request and saw a link to it appear in the footer right away. Her colleague Ben did the same on his machine and got nothing.

The link is Claude Code's PR status badge. Its status refreshes as soon as a `git push` succeeds in the session, or as soon as a `gh pr` command that changes the pull request succeeds there, such as `gh pr create` or `gh pr merge`. Amara's `gh pr create` triggered the refresh.

Ben has the environment variable `CLAUDE_CODE_DISABLE_NONESSENTIAL_TRAFFIC` set in his shell profile. When that variable is set, Claude Code doesn't check pull request or merge request status, which covers GitHub pull requests and GitLab merge requests alike. To get status checks, he starts Claude Code without it.